**Finding every MCP tool that has a UI**

Smoke-testing the user interfaces on an MCP server starts with knowing which tools come with one, meaning an MCP App. The names can be pulled from the command line by keeping the entries where `hasApp` is set and printing each `toolName` with `jq -r`. Those fields come from the MCP Inspector CLI when `tools/list` runs with the `--app-info` flag against the HTTP server stored in `$URL`:

```bash
mcp-inspector --cli "$URL" --transport http --method tools/list --app-info \
 | jq -r 'select(.hasApp) | .toolName'
```